Someone who wants to build interactive training without leaving Claude to get started can look in the Claude marketplace, where a plugin exists for that job. It works by connecting Claude to Articulate, so that the training can be built right from Claude. The plugin carries the same name as the service it connects to: it is listed simply as Articulate.